Proving that organization-level settings reach the Claude Code command-line tool on Claude for Government (early access) takes a deliberate change and a fresh session. The administrator picks a test organization and alters a single setting whose effect can be seen. A member of that test organization then opens a new Claude Code session and looks for the altered behavior. If it shows up, the organization's settings are arriving. The edit itself is made under Claude Code on the **Config** page.